The validation test for conversation starters in the Sales/BD template of the S&P Global plugin's tear-sheet skill is a check Claude is told to run before finalizing each suggested question. The question must contain at least one specific number, date, product name or initiative name drawn from the tear sheet. A question that could apply to any company in the sector fails, and the template's example of a generic one is "How are you thinking about AI?" A specific question, by contrast, demonstrates preparation.